Staying ahead of Claude model retirements is mostly a matter of timing. A developer looks at Anthropic's documentation on a regular basis for deprecation news, tries newer models against the application long before the current model's retirement date, and changes the code to the recommended replacement at the earliest opportunity. When migration help is needed or questions come up, the support team is the contact. These four habits are Anthropic's best practices for model deprecations.